An operations manager at a logistics firm has just added an AI agent to her team. She wants concrete habits for deciding when she can stop checking everything it produces.

Anthropic's article "Building effective human-agent teams" lists four practices that teams at Anthropic use to build trust with agents over time. First, they review agent work manually in the beginning to vet quality, provide feedback and design task verification checklists. Second, they tell the agent to use a "verifier" agent, a second agent that checks its work, as part of the task. Third, they build reflection into the cycle by asking agents to review their own misses so work improves. Fourth, they track which kinds of tasks each agent has earned autonomy on and expand scope per task type after repeated successes. The principle behind these is autonomy in proportion to demonstrated reliability.